When an MCP (Model Context Protocol) tool should return data that a client can validate, a JSON string in a text block is not the only option. Serializing with `JSON.stringify(result)` works, according to the tool-design reference shipped with the `build-mcp-server` skill in Anthropic's `mcp-server-dev` plugin (repository anthropics/claude-plugins-official). That reference points out that the spec also offers typed output as a first-class feature, which clients are able to validate. The two pieces that provide it are named `outputSchema` and `structuredContent`.